Possession is all it takes to charge a customer with their OAuth access token in Claude Platform Linked billing (beta), right up to the moment it expires. That is why the two tokens and their expiry times go into a secret store that nothing but the refreshing service can read. Incidents split into two cases. Losing a refresh token is fixed by linking the customer again. Exposure of a token requires one more action beforehand, which is to unlink the customer, and only then link them anew.